The content-strategy skill in Anthropic's Small Business plugin still runs when no connectors are set up, and it calls this a supported path, not a degraded one. Claude asks the owner to export their sales history and upload it, naming the export by the label the owner will actually see in the app. A pasted list of what sold and roughly when is also accepted, in which case Claude is to say plainly that the read is rougher and then run the analysis.